The `execution_identity` field on an agent supplies the default IAM role for that agent's sessions in Claude Managed Agents on Amazon Bedrock (beta). Two cases depart from that default. First, a session can name a different role, and it then runs as the role it named. Second, when an agent works as a subagent inside a coordinator agent's session, it takes the role of that session, and the role configured on the subagent's own agent is not the one it runs as.